**Q: What are the steps for getting an MCP proposal sponsored through a Working Group?**

SEP-3398, the Model Context Protocol (MCP) release cycle proposal accepted on 2026-10-14, describes this path for a SEP sponsored by a Working Group (WG):

1. Develop the proposal in a repository or fork that the WG designates. It must be publicly readable.
2. Get approval through the existing WG decision-making process.
3. The WG lead records the decision along with any unresolved concerns.
4. The WG lead submits the ready SEP to the SEP review queue at https://voting.modelcontextprotocol.io/p/seps.

Before that submission for formal review, a canonical SEP pull request must exist in the main MCP repository. WG approval gets the proposal to review, and formal acceptance remains a separate decision.